To find the open group meetings and maintainer meetings of the Model Context Protocol (MCP) project, a contributor checks the project's meeting calendar. Its address is meet.modelcontextprotocol.io. Among MCP's communication channels, which also include Discord, GitHub Discussions, GitHub Issues and security advisories, the calendar is the one designated for these meetings.